**Q: An intruder may have reached the host that ran our MCP tunnel stack. What's the order of work to get Claude Enterprise talking to our MCP servers again?**

Start with the host. Any cluster or host that could be compromised is rebuilt or replaced before anything new is installed. The Owner and the engineer who runs the stack then set up a new tunnel, since archiving the old one was permanent.

Choose your files next. A tunnel whose banner said "This is a beta tunnel" needs new ones, while reused Helm values or a reused `.env` need the new tunnel's ID and domain. Then follow the Helm setup or the Docker Compose setup, using new tokens and a new certificate authority (CA). Finally, add the connectors again, with their new URLs.